# Identity and description in a Claude Code plugin manifest

A Claude Code plugin describes itself in a manifest, the file `.claude-plugin/plugin.json`. Of all its top-level keys, only `name` is required. It is the plugin's identifier, it should be written in kebab-case, and Claude Code namespaces every component under it: an agent `reviewer` in the plugin `deploy-tools` appears as `deploy-tools:reviewer`. The optional `displayName` string is what the UI shows in place of `name`. For a plugin installed from a marketplace, a `displayName` on the marketplace entry takes precedence.

Six fields describe the plugin:

- `description`: a short explanation of what the plugin provides.
- `author`: an object whose `name` is required and whose `email` and `url` are optional.
- `homepage`: a documentation URL, which must parse as a URL.
- `repository`: the source repository URL, which isn't validated.
- `license`: an SPDX identifier such as `MIT` or `Apache-2.0`.
- `keywords`: an array of discovery tags.

A plugin's listing in Anthropic's directory takes its icon and links from five further strings: `icon`, `documentationUrl`, `supportUrl`, `privacyPolicyUrl` and `termsOfServiceUrl`.

Two keys affect what users run. Once `version` is set, users stay on that version until the author changes the string. Three kinds of plugin aren't pinned this way: one with a `command` source, one from a marketplace hosted on claude.ai, and one loaded in place from a marketplace added from a local path. The boolean `defaultEnabled` decides whether the plugin starts enabled when the user hasn't set it, and its default is `true`.

```json
{
  "name": "deploy-tools",
  "displayName": "Deploy Tools",
  "version": "1.2.0",
  "description": "Deployment commands and a review agent",
  "author": { "name": "Example Team", "email": "dev@example.com" },
  "homepage": "https://example.com/docs/deploy-tools",
  "license": "MIT",
  "keywords": ["deployment", "ci"]
}
```